A landscaper has a crew booked for tomorrow and wants a number for the chance of rain, not an essay about the weather. Questions of that shape are the purpose of `parallel-decide`, a skill in the Parallel plugin for Claude. Its description calls it "CLI-backed decisions grounded in current web evidence," where CLI refers to a command-line interface. The description tells Claude to use the skill for three kinds of request: a yes/no probability, a choice among named options, or a score on an ordered scale. The rain question is the first kind. If the landscaper named three suppliers and asked which to pick, that would be a choice among named options. Asking for a rating from low to high would be a score on an ordered scale.